Kwame manages a bike shop and has drafted fifteen duties for a service manager opening, most starting with "help with." He suspects the list is too long but isn't sure what to cut. Anthropic's Small Business plugin addresses this in the job-post-builder skill, whose Job Post Structure Guide is the reference Claude uses for every job post. The guide's What You'll Do section is a bulleted list of 4–7 items. It says to avoid exhaustive laundry lists and to prioritize the 4–7 things that matter most. Bullets use action verbs, and each one starts with what the person will *own*, not what they'll *help with*. Kwame would therefore pick at most seven of his fifteen duties and reword each around ownership, so that "help with repair scheduling" becomes "own the repair schedule."